# Briefing: accounts, disclosures and configs in the commerce-agents telecom API

The `api/` folder of `examples/telecom` in Anthropic's anthropics/commerce-agents repository serves ACME Mobile, a demo carrier running on fixtures. Four of its files settle who the demo users are, what the shopping agent reads about them, and how each of the two agents is configured.

**Profiles and routes (`api/main.py`).** Two demo profiles are defined: `demo-user` is a subscriber and `demo-user-2` is a prospect. Memory is in-process and seeded from `data/memory-seed.json`. The add-to-cart button route accepts devices and add-ons only, and `GET /api/account` serves the storefront chrome.

**Account context and service facts (`api/mock_telecom.py`).** The class `MockTelecom` is the example's `StorefrontBackend` over the fixtures. On every turn the agent reads account context through `get_account_context`, which covers upgrade eligibility, trade-in and bill. The service facts that stand behind `present_disclosure` come from `get_disclosure`.

**Agent configs (`api/agent_config.py`).** Both configs live in this one file. The shopping config turns on `enable_disclosures` and keeps the default `domain_rules` on account values. The merchant config lists the regulated fee fields in `protected_fields`.

**Portal reads (`api/merchant.py`).** On the merchant side, this file provides `today_snapshot` for the overview and the portal's `/base` read.